**Looking for project instructions in the wrong place**

While drawing an architecture diagram for new hires, Jonas puts his team's project instruction file and the chosen response style in the box for "instructions the model reads before the conversation starts." A colleague says the diagram is wrong but can't explain why.

The colleague is right. In Claude Code, that box is the system prompt, which Claude reads ahead of the conversation on every request. CLAUDE.md files, which hold project instructions, aren't part of it. Neither are the instructions of an output style.

Claude Code delivers both inside the conversation as system reminders, which are messages it adds to give Claude context. Jonas should move those two items into the conversation box. If his team wants text in the system prompt itself, the flags are `--append-system-prompt` to add and `--system-prompt` to replace.